**Deleting a file with AWS credentials (Claude Platform on AWS)**

AWS credentials authenticate a file deletion on Claude Platform on AWS. The access key ID and secret access key are passed through `--user`, the session token travels in `x-amz-security-token`, and `--aws-sigv4` has curl apply AWS SigV4 signing. The workspace is named in `anthropic-workspace-id`.

```bash
curl https://aws-external-anthropic.$AWS_REGION.api.aws/v1/files/$FILE_ID -X DELETE -H 'anthropic-version: 2026-10-21' --aws-sigv4 "aws:amz:$AWS_REGION:aws-external-anthropic" --user "$AWS_ACCESS_KEY_ID:$AWS_SECRET_ACCESS_KEY" -H "x-amz-security-token: $AWS_SESSION_TOKEN" -H "anthropic-workspace-id: $ANTHROPIC_AWS_WORKSPACE_ID"
```

The operation being called is Delete File, from the beta part of the Claude API reference.